**Our tool runner loops over every call-like block in Claude's reply and emits a result for each one. Is that safe once we turn on the Claude API's tool search tool?**

It isn't, so add a filter. The tool search tool runs on Anthropic's servers, and Claude's call to it appears as a `server_tool_use` block with an ID starting with `srvtoolu_`. The response already contains that call's outcome, and a follow-up request carrying a `tool_result` for the `srvtoolu_...` ID is rejected. Have your runner act only on the `tool_use` block, which is Claude's call to the tool it discovered, and put that result in a user message:

```json
{
  "role": "user",
  "content": [
    { "type": "tool_result", "tool_use_id": "toolu_01XYZ789", "content": "Sunny" }
  ]
}
```